The Zoom Video SDK for Windows, as the Zoom plugin's singleton hierarchy guide describes it, exposes features through helpers such as `getVideoHelper()`, renders video with the Canvas API or Raw Data Pipe, and delivers events through delegate callbacks. The Zoom Video SDK for Web differs on all three points. Features come from the Stream and from feature clients, reached with calls like `getMediaStream()` and `getChatClient()`. Rendering uses `attachVideo()`, which returns a VideoPlayer, and events are subscribed with `client.on('event', handler)`.